**What's "list cost" in Claude Managed Agents, and what goes into it?**

List cost is the running total that a session budget (the optional spend cap set at session creation) is compared against. The platform computes it continuously, pricing what the session consumes at public list rates. Three items add to it:

- model tokens, at the list price of each model that served them;
- web searches, at $10 per 1,000;
- session running time, at $0.08 per hour.

As an illustration, a session that runs for 5 hours and makes 300 web searches has accumulated $0.40 for time and $3.00 for searches, or $3.40 before any tokens are counted. Size the cap with all three items in mind.